**Are `anyOf` and `$ref` banned in the same way?**

*A colleague told me that `$ref`, `oneOf`, `anyOf` and `allOf` are all forbidden throughout a custom tool schema. I'd like to confirm before I write a validator.*

Your colleague merged two rules with different reach. For the `input_schema` of a custom tool in Claude Managed Agents (beta):

- Reference keywords such as `$ref` are rejected anywhere in the schema, however deeply nested.
- `oneOf`, `anyOf` and `allOf` are rejected at the top level of the schema.

A validator therefore needs a recursive walk for references and a root check for the three combinators. Both of these schemas fail, each under a different rule:

```json
{ "allOf": [{ "type": "object" }] }
```

```json
{ "type": "object", "properties": { "item": { "$ref": "#/$defs/Item" } } }
```

Fix the second by writing the referenced schema inline.